A property management platform starts one assistant run per maintenance request. When something goes wrong, the on-call developer scrolls through logs full of opaque IDs, then consults a side spreadsheet that maps each ID to a building and a request number.

Two optional parameters on session creation in Claude Managed Agents let that context travel with the session itself. The `title` string is a human-readable name that appears in logs and dashboards. The `metadata` object holds user-provided key-value pairs, with a maximum of 8 keys on a session. With the TypeScript SDK:

```ts
const session = await client.beta.sessions.create({
  agent: agent.id,
  environment_id: environmentId,
  title: "Leaking tap, Elm Street building",
  metadata: { building: "elm-street", request: "4412" },
});
```

Here the title serves the person scanning a dashboard, while the metadata keys carry the platform's own references. Both are fields of the session object that the API returns, and both can be changed with a session update.